**Another try at the preferred model, or storage right away?**

After server-side fallback answers on a Claude API message thread (a beta feature that keeps the conversation on the server), you choose between two outcomes. One guarantees a stored thread now, at the price of staying on the model that stepped in: a new thread on the fallback model. The other gives the requested model another chance, yet stores nothing if a fallback model replies again, so the step repeats on the following turn. That second option is the same request again, with `model` and `fallbacks` unchanged, and it is what the SDK thread helper sends.